**Plugin marketplaces for Claude organizations**

Plugin marketplaces are the way owners on Claude Team and Enterprise plans hand out curated plugins across their organization. An owner creates a marketplace, adds plugins to it, and decides exactly which of them members can see and use. Once distributed, a plugin shows up in chat (on the web and in the Chat tab of Claude Desktop), in Claude Cowork, and in Claude Code sessions where the member has signed in with the same Claude account. The feature works only when the organization has both Cowork and Skills enabled.